**We've pinned the new Rivet version, diffed the TypeDoc pages and confirmed our handlers' event fields. By the Zoom plugin's checklist we're finished, correct?**

Not yet. Those steps cover three of the five items on the safe upgrade checklist for Rivet (`@zoom/rivet`) in the rivet-sdk skill of the Zoom plugin, a partner-built Claude plugin in anthropics/knowledge-work-plugins. Two revalidation steps remain.

One is "Revalidate OAuth install/callback flow and token persistence." The other is "Revalidate per-module port and `/zoom/events` mapping." In practice, you confirm after the upgrade that the OAuth install and callback still work and tokens are still persisted, and that each module's port and its `/zoom/events` mapping are still correct. The same skill lists module and auth behavior drift across versions among Rivet's compatibility risks.